**Q: Clay hires tinkerers because it thinks every role is turning into an engineering role. True?**

True, by the account of Kareem Amin, Clay's co-founder and CEO, who was quoted in "The Claude Code guide for startups" (August 20, 2026). Amin said Clay was not running away from having non-technical employees contribute but going towards it. In his words, "Our take is every role is becoming an engineering role because you can build software for it… so we hire people who are tinkerers, who are interested in building". The guide quotes him while making the point that expecting employees to use AI is one thing, and giving them access to Claude Code and the tools they need is another.